Stewdio, a Claude plugin for motion graphics, brand assets and animations, has tools that can be grouped by what their names refer to. The asset tools are `create_assets`, `list_assets`, `rename_asset` and `delete_asset`. The file tools are `create_file`, `list_files`, `rename_file` and `delete_file`. For XML it has `read_xml`, `write_xml` and `edit_xml`, and for comments it has `create_comment`, `list_comment_threads` and `resolve_comment_thread`.